**Q: Full command to start the claude-quickstarts Computer-Use Demo container after a local build?**

CLAUDE.md, the development guide in anthropics/claude-quickstarts, gives this command for the image tagged `computer-use-demo:local`:

```bash
docker run -e ANTHROPIC_API_KEY=$ANTHROPIC_API_KEY -v $(pwd)/computer_use_demo:/home/computeruse/computer_use_demo/ -v $HOME/.anthropic:/home/computeruse/.anthropic -p 5900:5900 -p 8501:8501 -p 6080:6080 -p 8080:8080 -it computer-use-demo:local
```

The `-e` flag passes your `ANTHROPIC_API_KEY` into the container. Two volumes are mounted: the `computer_use_demo` code directory under your current directory goes to `/home/computeruse/computer_use_demo/`, and `$HOME/.anthropic` goes to `/home/computeruse/.anthropic`. Four ports are exposed, namely 5900, 8501, 6080 and 8080, each mapped to the same number on the host.